December 4, 2026 is the date of the Claude changelog entry in which Anthropic announced a new beta for organizations on Team and Enterprise plans. Eligible organizations were to receive it gradually rather than all at once. The entry's title named the feature: "Computer use in Claude Code is now in beta on Team and Enterprise".